Say you are unsure how `auto_pager()` behaves in Anthropic's beta Rust SDK, or you have an idea that would make the `anthropic` crate easier to use with the Claude API. The question and the idea go to the same place as a report of a bug would. Each is filed as a GitHub issue, and the address for opening one is https://github.com/anthropics/anthropic-sdk-rust/issues.